The `root-cause-capa` skill, part of Anthropic's Claude for Manufacturing plugin in the anthropics/claude-plugins-official repository, tells Claude to emit a supplier-caused flag when the leading candidate root cause points at purchased material. The flag follows the contract in `shared/contracts/supplier-caused-flag.md` and is the trigger into the plugin's Chain 5, where a sourcing action starts. A tie for first place does not raise it. When the material candidate is tied with another, Claude is instructed to say so, name the cheapest test that would separate them, and hold the flag until that test runs.